**Q: What model size and training settings does Anthropic's bio-research plugin use for MultiVI, and how does it check the run?**

The MultiVI reference in the plugin's scvi-tools skill builds the model with 20 latent dimensions (`n_latent=20`), two encoder layers and two decoder layers. Training is capped at 300 epochs with a batch size of 128, and early stopping is switched on with a patience of 10. To check training, it plots `model.history['elbo_train']`. In the code below, `mdata` is the MuData object of RNA and ATAC data that has already been registered with `scvi.model.MULTIVI.setup_mudata`.

```python
model = scvi.model.MULTIVI(
    mdata,
    n_latent=20,
    n_layers_encoder=2,
    n_layers_decoder=2
)

model.train(
    max_epochs=300,
    early_stopping=True,
    early_stopping_patience=10,
    batch_size=128
)

model.history['elbo_train'].plot()
```